Mateo maintains a desktop app that starts large dataset analyses through an MCP server. He wants to write each job into his local history the moment the user clicks, but his code waits for the first reply and digs an identifier out of it before saving anything.

The Model Context Protocol proposal SEP-1686 (created 2025-10-20) removes that step with client-generated task IDs. The client already knows the ID, so it does not need to parse the initial response for a server-assigned identifier before polling. This is particularly valuable in asynchronous programming models where the client wants to store the ID before the response arrives. Mateo generates the ID, saves it, sends the request, waits for `notifications/tasks/created` as the proposal recommends, and polls `tasks/get` with that ID.

The proposal documents the experimental tasks feature of the `2025-11-25` specification and is kept as a historical record.